Microsoft Foundry offers Agent Skills through the Messages API for all models, with two conditions. Skills work only on deployments hosted on Anthropic. In addition, Foundry does not support the skill version download endpoint:

```
GET /v1/skills/{skill_id}/versions/{version}/content
```

Agent Skills are modular packages of instructions, metadata and optional resources such as scripts and templates, which Claude uses automatically when they are relevant to a request.